**Can I issue long-lived JWT-SVIDs for the Claude API? We don't use SPIRE, so I assume its limits don't apply.**

The limit that matters comes from Anthropic, and it covers every SPIFFE implementation. With Workload Identity Federation (WIF), your workload presents its JWT-SVID, a signed SPIFFE identity token, to Anthropic's token-exchange endpoint. That endpoint refuses any identity token with a lifetime longer than the maximum configured on the federation issuer. By default the maximum is 1 hour, so a two-hour token is rejected under default settings no matter which product minted it.

Teams that do run SPIRE should keep `default_jwt_svid_ttl` no higher than the issuer's maximum. Check individual registration entries too, because any lifetime override on an entry has to respect the same ceiling.